**Can I crop straight from the boxes Claude returns?**

*My script asks Claude Sonnet 5.5 where the signature is on a scanned form, then crops the full-size original with those numbers. Good enough?*

Not without two more steps. Bounding boxes and points from Claude are absolute pixel coordinates, but they're measured on the image Claude processes after any resizing. When your scan was downscaled, they won't match the original. Either resize the scan before sending so Claude works on the same dimensions you do, or rescale the returned coordinates back to the original's size.

Second, coordinate and localization outputs from Claude Sonnet 5.5, as from other Claude models, are approximate. Verify the boxes before your script depends on them.